`depscore` is a tool name that appears in the Claude marketplace, where it is the only item in one plugin's "Tools" list. The plugin that lists it is Socket, an MCP (Model Context Protocol) server that brings real-time scanning of dependencies, the outside packages a project relies on, directly into Claude.